**Q: We've been using the earlier Claude in Slack for a while. I figure I either uninstall it before setting up Claude Tag or skip the install step entirely. Which one?**

Neither. A team coming from the earlier Claude in Slack follows the same Claude Tag setup steps as everyone else, and the existing app stays.

Don't skip the install step, though. Even with the Claude app already in your workspace, open the Slack Marketplace listing at claude.com/claude-for-slack and click **Add to Slack**. That reinstalls over the existing app with its current permissions, and you keep your settings. In most workspaces only a Slack admin can install the app. The rest of setup is run by an Owner of a Claude organization on a Team or Enterprise plan.